A developer-experience administrator is preparing a one-page cheat sheet on Claude Code for two hundred engineers. He has pulled commands and folder paths from a slide deck that someone made a while ago, and he plans to post the sheet on the company wiki this afternoon.

One check belongs before the posting. Claude Code ships frequently, so version-specific details should be verified against code.claude.com/docs before they are distributed internally. That site covers `/init`, @-references, permission modes, skills, MCP and hooks. Individual topics have their own addresses: built-in commands are at code.claude.com/docs/en/commands, skills at code.claude.com/docs/en/skills, permissions at code.claude.com/docs/en/permissions, and MCP connectors at code.claude.com/docs/en/mcp.

He goes through the cheat sheet line by line, compares each command and path from the old deck with the matching page, corrects whatever differs, and then publishes it.